`ANTHROPIC_IDENTITY_TOKEN_FILE` points an Anthropic SDK at a file holding the identity token used for Workload Identity Federation. For SPIFFE workloads written in SDK languages other than Python and Go, it offers a route to the Claude API in three steps. Fetch the JWT-SVID (the workload's signed SPIFFE token) with the runtime's SPIFFE Workload API client or by running `spire-agent api fetch jwt`, write it to a file, and set the variable to that file's path.